**Q: I copied `client.beta.organization.claude_tag` into my TypeScript project. Is that the right name there, and do I have to set the beta header myself?**

TypeScript uses `client.beta.organization.claudeTag`. The namespace for the Claude Tag API (beta, Claude Enterprise organizations only) is `client.beta.organization.claude_tag` in its base form, and several SDK languages spell it differently:

| Client | Namespace |
| --- | --- |
| TypeScript | `client.beta.organization.claudeTag` |
| C#, Go | `client.Beta.Organization.ClaudeTag` |
| Java | `client.beta().organization().claudeTag()` |
| PHP | `$client->beta->organization->claudeTag` |
| Rust | `client.beta().organization().claude_tag()` |
| `ant` CLI | `ant beta:organization:claude-tag` |

You don't have to set the header. Both the SDK and the `ant` CLI send `anthropic-version` and `anthropic-beta` for you.